**Remembering why a number is calculated a certain way**

Six months after a report is set up, the only record of why a figure uses one calculation over another is a note written at the time. Claude is therefore told to write down an owner's clarification as they gave it, and not to settle unclear points silently. This instruction comes from the report-builder skill in Anthropic's Small Business plugin, whose rule reads "Ambiguity gets recorded in Notes, not silently resolved," Notes being a field of the saved report spec.